**`data.user_profile_id` in EFS webhook events**

`data.user_profile_id` identifies the customer's user profile in a `user_profile.program_status_updated` webhook event, which Claude Platform uses to signal a possible Enterprise Frontier Safeguards (EFS) status change:

```json
{
  "type": "event",
  "id": "whe_8c1d3e7a2f9b4d6e0a5c7f1b3d9e2a4c",
  "created_at": "2026-11-20T17:02:41Z",
  "data": {
    "type": "user_profile.program_status_updated",
    "user_profile_id": "uprof_011CZkZCu8hGbp5mYRQgUmz9",
    "id": "uprof_011CZkZCu8hGbp5mYRQgUmz9",
    "organization_id": "org_011CZkZBj9RsYd3wNcHvKq6t"
  }
}
```

No status appears anywhere in the payload. The ID goes into `GET /v1/user_profiles/{id}`, and the response's `programs.efs` holds the status.